**Q: Two arguments are giving me trouble in my Claude tool definition: a list of people's emails and a point in time. How are those typed?**

Both are ordinary JSON Schema inside the tool's `input_schema`. The `create_calendar_event` tool in Anthropic's "Build a tool-using agent" tutorial has one of each kind. For the list, its `attendees` field uses `"type": "array"`, and `items` says that every element is a string in `email` format. For timestamps, `start` and `end` are strings with the `date-time` format. As Python dictionary entries under `properties`:

```python
"start": {"type": "string", "format": "date-time"},
"end": {"type": "string", "format": "date-time"},
"attendees": {
    "type": "array",
    "items": {"type": "string", "format": "email"},
},
```